**How do I restrict a Claude tool argument to a couple of allowed strings in Ruby? I planned to list the choices in the description and hope for the best.**

Put the choices in the field's type. For the beta tool runner in the Anthropic Ruby SDK, a tool's parameters are declared in an input class that inherits from `Anthropic::BaseModel`, and a fixed set of values is typed with `Anthropic::InputSchema::EnumOf`:

```ruby
class GetWeatherInput < Anthropic::BaseModel
  required :location, String, doc: "The city and state, e.g. San Francisco, CA"
  optional :unit, Anthropic::InputSchema::EnumOf["celsius", "fahrenheit"],
           doc: "Temperature unit"
end
```

Each line follows one pattern: a symbol for the name, then a type such as `String` or `Integer`, then a `doc:` string. Begin the line with `required` for a mandatory field, as with `:location`, or with `optional` for a field that can be omitted, as with `:unit`.